# How `flatten_asm` Walks an ASM Document

ASM is a hierarchical JSON format that is semantically rich, while spreadsheets, databases and many lab systems need flat tables. The flattening guide of the instrument-data-to-allotrope skill, part of the bio-research plugin in the anthropics/knowledge-work-plugins repository, bridges the two with a Python function, `flatten_asm(asm_dict, technique="cell-counting")`. It is written with the `json` and `pandas` libraries. Its inputs are parsed ASM JSON and an ASM technique type, and its output is a pandas DataFrame holding one row per measurement.

The technique name determines where the function looks. It forms one key for the aggregate document and another for the list of technique documents inside it, and it reads both with `.get()` so that a missing key yields an empty dict or list:

```python
agg_key = f"{technique}-aggregate-document"
agg_doc = asm_dict.get(agg_key, {})

device = agg_doc.get("device-system-document", {})
device_info = {
    "instrument_serial_number": device.get("device-identifier"),
    "instrument_model": device.get("model-number")
}

doc_key = f"{technique}-document"
for doc in agg_doc.get(doc_key, []):
    meas_agg = doc.get("measurement-aggregate-document", {})
    common = {
        "analyst": meas_agg.get("analyst"),
        "measurement_datetime": meas_agg.get("measurement-time"),
        **device_info
    }
    for meas in meas_agg.get("measurement-document", []):
        row = {**common}
```

Instrument details are read once, from the aggregate document's `device-system-document`. There, `device-identifier` becomes the column `instrument_serial_number` and `model-number` becomes `instrument_model`.

One level down, each technique document contributes its `measurement-aggregate-document`. The `analyst` field keeps its name, and `measurement-time` is renamed `measurement_datetime`. These two values are merged with the device details into a dict called `common`. Every entry in the `measurement-document` list then starts its row as a copy of `common`, which is how the shared metadata comes to be repeated on each row.